Threat models are reachable from Claude through three tools once the Pi Security plugin from the Claude marketplace is added. Going by their names, one lists apps, one gets an app, and one gets a section of an app. These are `pi_threat_model_apps_list`, `pi_threat_model_app_get` and `pi_threat_model_app_section_get` respectively, and they are the only threat model tools among Pi Security's 21.